Before an equity research initiation report goes out, Claude verifies that its price target agrees with the valuation analysis and that every number equals the one in the financial model exactly. It also confirms that revenue reads the same in tables and text, that growth rates are computed correctly, and that percentages add up to 100% where applicable. On the citation side, it tries 5-10 hyperlinks chosen at random and looks for a source line on each figure and table. These checks appear in the Task 5 quality checklist of the initiating-coverage skill in Anthropic's anthropics/financial-services repository.